A backend engineer, Tobias, is building a release-notes agent in TypeScript and wants it to use skills and subagents that live in a second repository. He notices that the Agent SDK option is spelled like the `permissions.additionalDirectories` key from Claude Code settings files, and he wonders whether it grants file access only.

The shared name is misleading. The Agent SDK's TypeScript option `additionalDirectories` hands every entry to Claude Code as `--add-dir`, and the Python option `add_dirs` does the same. Directories supplied either way behave like directories added with the flag. They therefore receive the configuration-loading exceptions that flag-added directories get, such as loading `.claude/skills/`, `.claude/commands/` and `.claude/agents/`.

Tobias can list the second repository in `additionalDirectories`, and his Python colleague can use `add_dirs`. Neither option makes the directory a full configuration root, and both need the `project` setting source included for skills, commands and subagents to load.